Any text normally works as the "product line" label on Claude projects at a furniture maker. So a developer is puzzled when "nordic-oak", the name of a discontinued range, is refused with status `400` while a freshly invented name goes through.

The labels are project tags, set through the Admin API (beta, header `ce-project-tags-2026-10-09`). A tag key can take any value and still keep a list, and a value that is archived on that list is refused. The error reports this as `tag_value_archived` in `error.details.error_code`: the key takes any value, but this particular one is archived.

The fix is to use another value, for example "nordic-oak-reissue", provided that it follows the rules for tag values. A similar-looking code, `tag_value_not_on_list`, covers a different setup, in which the key takes only the values on its list.